**I'm putting a try/catch around webhook verification for Claude Managed Agents and guessed the exception lives somewhere under `Anthropic\Beta`, like the webhook client does. Which class should the catch name?**

The guess is off: the method is on the beta client, but the exception is in the core namespace. Catch `Anthropic\Core\Exceptions\WebhookException`. The PHP SDK's `$client->beta->webhooks->unwrap()` checks the signature against `ANTHROPIC_WEBHOOK_SIGNING_KEY`, then either returns the typed event or throws that class.

```php
use Anthropic\Core\Exceptions\WebhookException;

try {
    $event = $client->beta->webhooks->unwrap(
        file_get_contents('php://input'),
        getallheaders(),
    );
} catch (WebhookException $e) {
    // no event was returned; stop handling this request
}
```

Code placed after the `unwrap()` line inside the `try` block runs only when a typed event came back.